Different needs map to different controls in self-hosted Claude Managed Agents. Restricting which hosts a sandbox can reach is the job of the egress gateway. Keeping credentials away from an agent's sandbox and prompt calls for credential vaults, and ruling on a tool call ahead of execution calls for permission policies. Finding out that an agent did something risky falls to risk detection, which works together with those three.